# Handoff note: the polyglot build agent's Managed Agents environment

You are inheriting the cloud environment (the sandbox configuration) for our build agent, which runs on the Claude Managed Agents beta. The Python definition is below, and you will be re-creating it from a C# service.

```python
environment = client.beta.environments.create(
    name="polyglot-build",
    config={
        "type": "cloud",
        "packages": {
            "gem": ["rails:7.1.0"],
            "go": ["golang.org/x/tools/cmd/goimports@latest"],
            "pip": ["pandas", "numpy", "scikit-learn"],
            "npm": ["express"],
        },
        "networking": {"type": "limited", "allow_package_managers": True},
    },
)
```

**What gets installed, and when.** Everything under `packages` is in place before the agent uses the sandbox. Managers execute in the sequence apt, cargo, gem, go, npm, pip. We leave out `apt` (system packages via apt-get, such as `"graphviz"`) and `cargo` (Rust), the two other supported keys.

**Versions.** Only Rails is fixed to a release. To pin more, follow each manager's pattern: `"express@4.18.0"` under `npm`, `"sqlalchemy==2.0.30"` under `pip`, `"hyperfine@1.18.0"` under `cargo`.

**Names in your language.** C# and Go capitalize the fields: `Name`, `Packages`, `Networking`, `AllowedHosts`, `AllowPackageManagers`. Java and PHP code shows `allowedHosts` and `allowPackageManagers`. Should the agent gain MCP servers, watch the casing of `allow_mcp_servers`: C# wants `AllowMcpServers`, whereas Go uses `AllowMCPServers`, Java `allowMcpServers` and PHP `allowMCPServers`.

**The line not to lose.** Keep `AllowPackageManagers` set to `true` inside `Networking`. A `limited` environment that declares packages without that flag is refused with a 400 error.